The head of sales at a company being acquired argues that a small distributor agreement is too minor to mention to the buyer. Samir, the in-house deal lawyer, notices that it contains an exclusivity clause, and exclusivity is one of the tests in the purchase agreement's definition of "Material Contract."

The material-contract-schedule skill, part of the corporate-legal plugin in Anthropic's claude-for-legal repository, settles this by the text of the agreement. According to the skill, the purchase agreement's definition controls and is applied mechanically. The separate tests inside the definition are called prongs, and every contract that meets any prong goes on the schedule. One prong is enough. The distributor agreement meets the exclusivity prong, so under the skill's rule it is listed regardless of how minor the sales team considers it.